**Design note: why customizations need a deliberate posture**

*Context.* Governance is the third of the five decisions in a Claude Enterprise deployment. Its subject is three kinds of customization: skills and plugins, projects, and organization instructions. For each, it settles how much of one member's setup can reach other members. The organization's rule for who may create, share and scale customizations is called its posture.

*What sharing gains.* A skill (a packaged workflow that Claude loads when needed) built by one member can codify a process the team already runs. That process then spreads in a more uniform form, often faster and at higher quality.

*What sharing risks.* Without governance the result can be sprawl. An organization may accumulate tens of near-duplicate skills. Untested workflows may reach teams that assume someone reviewed them. Sensitive data may become accessible because a project, a workspace with persistent context and files, was shared organization-wide.

*Questions the posture must answer.*

1. What are customizations allowed to do when they run?
2. Who can create them, and who can use them?
3. How do they move from the member who built them to everyone else?

*One control and its cost.* Switching off "Public projects" bears on the third question. Every public project becomes private, and no one can make a new project public. The cost is that anyone who wasn't added to a formerly public project loses access to it. Members can still share with named people or groups. Sharing a project with a group is in beta, so the granularity available may differ from one organization to another.